**Q: I'd have thought the best pilot for Claude is our hardest, most unusual matter, to really prove its worth. Right?**

Anthropic's advice points the other way. The adoption roadmap in its guide "Claude for the legal industry" warns against piloting Claude on novel or high-stakes matters without strong human review. It recommends picking work that is document-heavy and standard in shape. For an in-house team, that might be triage of NDAs (non-disclosure agreements) or drafting PIAs (privacy impact assessments). For a law firm, it could be diligence document review or first-draft research memos. The warning is conditional: it concerns taking on novel or high-stakes work when strong human review is not in place.